# Shared storage and lost writes in Claude Code mods

A mod is a Claude Code plugin whose code can draw interface elements such as panes and buttons. To keep values after a session ends, a mod saves them in `$.store`, reading with `$.store.get` and writing with `$.store.set`.

The store does not belong to a single session. All local sessions on one machine that run the same mod share one `$.store`. A value saved in one terminal can be read from a second terminal, and the second session can also overwrite it. Anthropic-hosted cloud sessions differ, because Claude Code saves their `$.store` on the session's VM.

Sharing matters because a `get` followed by a `set` is not atomic: the two calls are separate steps, and another session can act between them. Suppose two sessions each read a count of 4, each add one, and each write the result back. They race, the second write replaces the first, and the store holds 5 after two increments.

Two techniques make such a lost write less likely:

1. **One key per item.** A `set` changes only the key it names. Sessions that write different keys therefore leave each other's values alone.
2. **A fresh read just before the write.** When several sessions change the same value, the mod calls `get` again immediately before `set` and computes the new value from that result.

The second technique shortens the window in which a write can disappear without closing it. If another session writes the key after the `get` and before the `set`, that write is still replaced.